ZDR, short for zero data retention, is one of two conditions that add a data retention step to a Messages API migration to Claude Opus 5.6. The other condition is using a cloud platform. If either one describes your organization, meet the Claude Opus 5.6 data retention requirement as part of the move to `claude-opus-5-6`. The starting model makes no difference: the step applies from Claude Opus 5.5, from earlier Opus models, and from Claude Sonnet 5 or later.